**Q: First week on this codebase, so bear with me! I keep seeing refusal category values in our Claude API logs and have no idea what they mean. Is there something like a glossary?**

The closest thing is Anthropic's "Refusal categories" reference for Claude Platform. A refusal is a request that the model declined, and the refusal category is the value that classifies it. For each value, the reference gives you three pieces of information:

- **Scope:** what that value covers.
- **Models:** which models return it.
- **Handling:** how to deal with a refusal of that kind.

Take a value from your logs and look up all three. If you also want the full set of fields on a refusal, those are described separately, in the "Refusal responses" reference.